The handover note for a hotel group's guest-review digest was short: a key and an address ending in `services.ai.azure.com`. The PHP contractor has to turn those two items into a working connection to Claude.

They belong to Microsoft Foundry, and the Anthropic PHP SDK (`anthropic-ai/sdk`) has a client for it. Its constructor is private, so it is created through `fromEnvironment()` and not with `new`. The key goes in the `ANTHROPIC_FOUNDRY_API_KEY` environment variable, where the client reads it. Either `baseUrl` or `resource` is required:

```php
use Anthropic\Foundry;

$client = Foundry\Client::fromEnvironment(
    baseUrl: 'https://<resource>.services.ai.azure.com/anthropic/v1',
);
```

The contractor fills in `<resource>` with the hotel group's resource name. Through at least SDK version 1.22.0, `Foundry\Client` has no `->beta` and doesn't take `StructuredOutputModel` classes, which means a manual tool loop and a raw schema if the digest needs them.